**Q: My wildcard allow rules for shell commands used to wave things through in Claude Code. In auto mode some now seem to do nothing. Are they broken?**

Some are ignored on purpose. Claude Code 2.1.326 (November 16, 2026) changed auto mode to ignore some wildcard shell allow rules, such as ones that name no program or that start with `$HOME`. For those commands, auto mode's safety check makes the decision.

Windows paths changed too. Auto mode began judging wildcard allow rules whose program is a Windows backslash path, so calls matching them can be blocked. Exact rules kept their allow. At the time, Anthropic said it planned to restore rules that start with `.\`.